The Claude Team plan and the Claude iOS app were announced together by Anthropic on May 1, 2024, in a post titled "Introducing the Claude Team plan and iOS app." The Team plan was a new paid plan that let teams create a workspace with increased usage for members and tools for managing users and billing. The iOS app was a free download for all Claude users. Anthropic presented them as two updates for Claude released on the same day.